The migration ticket for a trail-map publisher's hiking assistant lists ten code tasks for moving from Claude Opus 4.8 to Claude Fable 5.2. One line on the company's account was never reviewed: the organization is on a legacy zero data retention (Legacy ZDR) arrangement.

That line belongs ahead of all ten tasks. Claude Opus 4.8 and Claude Opus 5 are both available under Legacy ZDR, so the arrangement never got in the way before. Claude Fable 5.2 requires 30-day data retention and isn't available under Legacy ZDR unless Anthropic expressly authorizes it. On the Claude API, a request from an organization or workspace that lacks 30-day retention returns a 400 `invalid_request_error`.

The team therefore starts by doing one of two things: enabling 30-day retention for the workspace, or confirming eligibility with its Anthropic account team. The code tasks come afterward.